**Q: Surely the Legacy ZDR exclusion only hit the first filtering release of Claude's web fetch, and `web_fetch_20260318` is clear of it?**

It isn't. In its default configuration, `web_fetch_20260318`, the newest web fetch version, is not eligible for Legacy ZDR or EFS ZDR (two zero data retention arrangements). The exclusion covers `web_fetch_20260209` and every later version, since they all use dynamic filtering: code that Claude writes and runs to filter fetched content before it reaches the context window.

You can stay on the newest version and turn the filtering off in your Messages API tool definition:

```json
{
  "type": "web_fetch_20260318",
  "name": "web_fetch",
  "allowed_callers": ["direct"]
}
```

The web fetch tool overall is eligible for zero data retention, with restrictions that apply to Covered Models.